# Reply to a Go team: you already have most of the Azure credential code

*Question:* "Our Go service on Azure uses the Azure Identity client library. To call the Claude API with our managed identity, do we write an HTTP call to the metadata endpoint, a token exchange and a refresh timer?"

*Reply:* None of the three is needed.

Calling the platform's local token endpoint is the approach for workloads without that library. They ask Azure Instance Metadata Service (IMDS) on VMs and VM Scale Sets, or the `IDENTITY_ENDPOINT` service on App Service, Functions and Container Apps, with the `resource` value `api://<APP_ID>`. Here `<APP_ID>` is the client ID of the app registration standing for the Claude API audience in your Microsoft Entra tenant.

Since the library is in place, request the Entra token from `DefaultAzureCredential` with the scope `api://<APP_ID>/.default`. It picks the right endpoint on every Azure platform, AKS with Entra Workload Identity included.

Hand the token to the Anthropic Go SDK through `option.WithFederationTokenProvider()`. The SDK then performs the exchange at `POST /v1/oauth/token` and keeps the access token refreshed. Where an SDK's option takes a token provider, the provider is called again for every refresh. Sibling services use `identity_token_provider` in Python, `identityTokenProvider` in TypeScript, `identityProvider` in PHP, `IdentityTokenProvider` in C#, `IdentityTokenConfig` in Java and `.identity_token()` in Rust.

The lifetime of the Anthropic access token comes from the federation rule, which matches the Entra token to a service account. An example rule named `azure-inference-worker` sets `"issuer_id": "fdis_..."`, `"target": {"type": "service_account", "service_account_id": "svac_..."}`, `"workspace_id": "wrkspc_..."`, `"oauth_scope": "workspace:developer"` and `"token_lifetime_seconds": 600`. That 600 describes the Anthropic token only, never the Entra token.